The owner of a small bakery asks an AI tool for a landing page and gets something tidy that looks oddly familiar, like many other pages she has seen. She wants it to feel like her shop.

Anthropic product designer Nate Parrott explains the cause in his July 24, 2026 article about Claude Design, the beta product for creating visuals with Claude. Left undirected, he says, Claude picks one of its favorite aesthetics, and "You'd probably recognize them." His remedy is to tell Claude what the design should look like, in one of three ways. The baker can specify fonts and colors directly. She can provide a moodboard, a set of images for inspiration. Or, if she has no preference yet, she can ask Claude to brainstorm font-and-color pairings and go back and forth until a pairing feels right.